Editing in the **Testing**, **In review**, or **Not approved** status is immediate for a Linked billing app (Claude Platform OAuth, beta), and this includes a live app whose change is in review. **Save changes** shows no confirmation dialog, and the status stays the same. A logo needs no button at all, since uploading or removing it saves it. During a review, your edit replaces what Anthropic is reviewing with the app as edited.